Tokens expire, and vendors change their API versions without notice. The first calls for a named renewal path, and the second calls for re-testing the surface once the change lands. Both apply to connectors in tiers 1, 2 and 3, while rate limits that appear only under real load, not during testing, are listed for tier 3 alone. These pairings of numbered connector tier and failure mode come from the custom-connector skill in the Claude for Manufacturing plugin by Anthropic.